**The `/data` volume mount in the Docker tier of "Hosting your agent"**

The volume mount at `/data` keeps a conversation alive when the container restarts. The Claude Cookbook notebook "Hosting your agent" (published May 22, 2026) showed this with a Python Claude Agent SDK research agent hosted in Docker. Two prompts went to the session `demo-1`, the container was restarted, and a third prompt followed:

```bash
cd hosting/docker && docker compose restart && sleep 3
curl -N -s -X POST http://localhost:8000/sessions/demo-1/messages \
  -H 'Content-Type: application/json' \
  -d '{"prompt":"Summarize what we have discussed so far."}'
```

The agent, running on `claude-sonnet-4-6`, answered with a summary of both earlier turns.